**Fixing `credential_host_restricted` on a domain entry**

`credential_host_restricted`, when it answers a domain entry request in the Claude Tag API, has two direct fixes. You can drop the host from your request, or you can change the block entry in claude.ai. The error arises because your organization blocks that host with an entry the API can't change. If claude.ai doesn't list the block entry, ask your Anthropic account team. The Claude Tag API is in beta and available to Claude Enterprise organizations only.